Dana runs a small bookkeeping practice and keeps hearing that she should learn to work with AI tools, but she wants a course with an order to it, one that fits her own starting point. AI School by MakeBox is a plugin listed in the Claude marketplace that suits this goal. It delivers MakeBox's AI school as an MCP App, and its listing offers a personal learning path together with practical lessons. The subjects it names are AI assistants, agents, Codex, coding agents, MCP and SaaS. Because the path is personal, Dana would follow a route of her own through those lessons. To start, she opens the listing at claude.com/marketplace/plugins/ai-school-by-makebox and selects "Add to Claude", which opens in a new tab.